Plan in one CI stage, approve, apply in the next: a greenhouse-monitoring company runs its Claude Platform changes this way, passing a saved plan between stages. One input is a secret for a vault credential, set through a write-only argument, the kind whose name ends in `_wo`.

A saved plan records the value of every variable that isn't ephemeral, so an ordinary variable would write the secret into that file. With the Anthropic Terraform provider (`anthropics/anthropic`), any variable that supplies a write-only argument is declared like this:

```hcl
variable "vault_secret" {
  ephemeral = true
}
```

The file that travels between stages still needs protection. Saved plans, along with any state or plan artifacts in CI, are handled as secrets.